After an hour of talking through quarterly results with Claude, Tomasz, a regional sales manager, has his argument worked out. His meeting is tomorrow morning, and his usual routine is to copy the points one at a time into a presentation program.

Claude Slides suits him better. It is one of Claude's named kinds of artifacts, and it is best for a deck built from the conversation. The discussion Tomasz has just had becomes the material for the deck. He can edit the result slide by slide, and he can present it from inside Claude.

He asks in the same conversation: "Turn this into a Claude Slides deck for tomorrow's review." Naming the kind is optional. If he only says that he needs a presentation from what they discussed, Claude picks the kind of artifact that fits the task.